**Q: curl command to download a skill version zip from the Claude API?**

Call the beta Download Skill Version Content endpoint on `api.anthropic.com`:

```bash
curl https://api.anthropic.com/v1/skills/$SKILL_ID/versions/$VERSION/content \
    -H 'anthropic-version: 2026-10-21' \
    -H "Authorization: Bearer $ANTHROPIC_API_KEY"
```

Set three shell variables first. `SKILL_ID` holds the skill's unique identifier, `VERSION` holds the ID of the version you want, and `ANTHROPIC_API_KEY` holds your key, which travels as a Bearer token. The request is a GET, and the response is that skill version's content as a zip archive. Because this command does not send the `skills-2025-10-02` beta header, `VERSION` is a version ID; requests that do carry that header use a Unix epoch timestamp there.